A token stored in a remote URL inside `~/.gitconfig` stays readable to a sandboxed shell command in a Claude Desktop Code session, even when the home directory is otherwise hidden. The same is true of the `config`, `ignore`, and `attributes` files in `~/.config/git`. System paths like `/usr` also remain visible, and so do the plugin and attachment folders of the session, though these turn read-only. These are the exceptions to the read block set by `blockReadsOutsideWorkingDirectories`, which needs Claude Desktop 1.46388.1 or later and a session on Claude Code v2.1.257 or later.